**The `slack_workspace` source**

`slack_workspace` is a nested attribute in the `sources` schema of `anthropic_beta_claude_tag_slack_workspace`, a resource of the Anthropic Terraform provider (public beta) that represents a connected Slack workspace. It is present under `sources.guest_policy`, `sources.instructions` and `sources.model`. Its schema lists one attribute, the read-only string `slack_workspace_id`, which is the workspace's identifier and starts with `slws_`.

```text
sources.guest_policy.slack_workspace.slack_workspace_id
sources.instructions.slack_workspace.slack_workspace_id
sources.model.slack_workspace.slack_workspace_id
```